The SigV4 service name is part of the signing context that changes when a workload migrates from Amazon Bedrock to Claude Platform on AWS. SigV4 signing itself remains supported. Integrations calling `bedrock-mantle.{region}.api.aws` sign with `bedrock-mantle`, and those calling `bedrock-runtime.{region}.amazonaws.com` sign with `bedrock`. After the move, both sign with `aws-external-anthropic`. The IAM action namespace makes the same switch, and the new setup also calls for two STS actions.